A retired geography teacher named Dieter has heard from his granddaughter that Claude could help him plan a walking holiday. He has the Play Store open on his Android device but isn't sure what to type to find Anthropic's own app.

The search phrase for Claude for Android is "Claude by Anthropic." Dieter's steps are short:

1. Open the Play Store.
2. Search for "Claude by Anthropic."
3. Open the app listing and click "Install," which starts the download.

The app supports Android 8.0 Oreo and above. Should the search not turn up the app, Dieter may be in an unsupported region, or his device or its Android version may be unsupported.